**Return, Space, and arrows in the Claude Docs tab list beside the text**

The list of doc tabs shown beside the text in Claude Docs keeps focus in place when a tab opens: Return (Enter on Windows) or Space opens the doc tab, and focus stays in the list. Headings act differently, since the same keys on a heading move you to it in the text. Right arrow shows what's under a row, meaning its subtabs and, on the doc tab you're on, its headings if it has two or more. Left arrow hides those rows again.